For `tool_choice` types `tool` and `any`, which force Claude to call a tool, the thinking mode matters. On models that accept these types, such as Claude Opus 5, adaptive thinking is compatible. Manual extended thinking, set with `thinking: {type: "enabled"}`, makes the Claude API return an error. Claude Fable 5.2, Fable 5.1, Mythos 5.2, Mythos 5.1, Opus 5.6, Opus 5.5, Sonnet 5.6 and Sonnet 5.5 are a separate case: they refuse both types with a 400 error under any thinking setting.